**Q: Every failure type left in our Claude app's eval is worth less than the run-to-run wobble. My instinct is to make the next change more sweeping so that something registers. Good plan?**

No. A fix can gain at most what the cases showing the targeted behavior currently lose, so enlarging the change does not raise that limit. When no single behavior loses enough to clear the noise floor (that wobble), the hill-climbing loop treats the situation as a stall. Categorize the failures right away, without waiting for further rounds. Then, in that round's status message, offer the user more reps (repeated runs per case) or more cases, since those lower the floor. Changing the eval set or the budget requires going back to the user first.